A meeting notes product has called the Messages API since the days of Claude Opus 4.1. Each time the team opted into a beta feature, someone added a line to the shared HTTP client, and those lines were never cleaned out. The product now runs on Claude Opus 4.6 and is heading to `claude-opus-5-6`.

Those opt-in lines are beta headers. Part of migrating to Claude Opus 5.6 is removing the ones that the model doesn't need. The cleanup is listed for code starting from Claude Opus 4.7, Opus 4.6, Opus 4.5 or Opus 4.1, so this product qualifies.

The instruction covers only unneeded headers, which makes it a review of each one in turn. The team should list what its client sends, drop those that Claude Opus 5.6 doesn't need, and test the trimmed requests in a development environment.